**Routing a stubborn extraction request to a person**

Suppose a schema requires a name, and the text sent to Claude contains none. Repeating such a Claude API request might never produce conforming output, and the same goes for an input that the schema has no way to represent. After a second failure, first verify that the prompt and the JSON schema request identical keys and values. If they match, record the request in a log or pass it to a human instead of discarding it. These steps apply to structured outputs requests that keep stopping with `schema_enforcement_failed` on models later than Claude 5.5.